**Q: What is Claude Duet, and when did it come out?**

Claude Duet is a new app in which Claude acts as a proactive agent. Anthropic announced it in the Claude changelog on October 21, 2026, under the heading "Claude Duet is now available as a research preview," and the entry carried a Beta label. What opened on that date was therefore a research preview. In the app, according to that announcement, Claude brings the user what needs their attention and does the tasks it is handed.